**Why channel work with Claude in Slack compounds**

Work that teammates can discover, redirect and extend, and that Claude can reuse in future threads, is work done in a channel. That is the reason Claude Tag, Claude's Slack product, favors a channel whenever several places would suit a task, with a team channel serving anything the group should watch and guide. The exceptions are personal tasks that need your own connections and data that shouldn't pass through a connection the channel shares. Those belong in a one-to-one DM with Claude.